**What strings are valid in `allowed_callers` for Claude's web search, web fetch and tool search tools?**

Four values are accepted: `"direct"`, `"code_execution_20250825"`, `"code_execution_20260120"` and `"code_execution_20260521"`. In the Claude Messages API, `allowed_callers` is an optional array on the tool's entry in `tools`, so it can hold more than one of them. The same set applies to the web search tool (for example `web_search_20260318`), the web fetch tool (for example `web_fetch_20260318`), and both tool search tools, `tool_search_tool_bm25` and `tool_search_tool_regex`. Each code execution value carries a date suffix; a bare `"code_execution"` is not in the list.

```json
{
  "type": "web_fetch_20260318",
  "name": "web_fetch",
  "allowed_callers": ["direct", "code_execution_20260521"]
}
```